Validating streamed tool input before running a tool

A tool input can reach Python code looking like a normal object while part of it is missing, with no exception raised. This happens in the Claude API's Python SDK when malformed JSON passes through the tolerant parser and comes out silently truncated. For a `write_file` tool that requires `path` and `contents`, the application checks the parsed object before writing anything. The server has not done that check, because it stops validating input for any tool defined with `"eager_input_streaming": True`.